**Automatic caching or explicit breakpoints for a Claude chat app?**

*Building multi-turn chat on the Messages API in Python. Which caching mode?*

Begin with automatic caching. One top-level `cache_control` field makes the API manage the breakpoint (the end of the cached prefix) for you, placing it on the last cacheable block and advancing it as the conversation grows:

```python
import anthropic

client = anthropic.Anthropic()
response = client.messages.create(
    model="claude-opus-5-6",
    max_tokens=1024,
    cache_control={"type": "ephemeral"},
    system="You are a helpful cooking assistant.",
    messages=[{"role": "user", "content": "How do I poach an egg?"}],
)
```

This shows the shape only; cached content must also reach your model's minimum token count. Choose explicit breakpoints, with `cache_control` on individual content blocks, when sections of the prompt change at different frequencies and you want them cached as separate prefix sections.